**How Agents Coordinate Without a Supervisor**

Anthropic's guide "Building Effective AI Agents," in its chapter on common architecture patterns, describes collaborative multi-agent systems as ones in which specialized agents interact peer to peer, so that coordination emerges from their interactions rather than being imposed by a central authority. The chapter names three implementation variations, which differ in how agents coordinate and share context: group chat orchestration, event-driven coordination and blackboard architectures.

In group chat orchestration, the medium is a shared conversation thread. Several agents take part in the thread and collaborate through discussion in order to solve problems, make decisions or validate work.

Event-driven coordination uses events as a shared language. Each event acts as a structured update, and these updates enable agents to interpret instructions, share context and coordinate tasks.

A blackboard architecture places a central knowledge repository among the agents. All of them can read from it and write to it, and the repository acts as the collective memory of the group.

The guide identifies the key challenge of collaborative systems as communication complexity together with the unpredictability of emergent behavior. Frequent communication between agents increases both computational cost and complexity. Emergent behaviors are those that arise without specific programming, and in multi-agent systems small changes can unpredictably affect how agents behave.